Primary endpoint, sample size per arm, total enrollment target, power and alpha are the statistical figures that appear in the example closing report for operations and statistics work in Anthropic's clinical-trial-protocol skill. Alongside them, Claude is told to list which intervention the protocol covers, its version and date, whether the step completed, which sections now exist, and how large the operations file is. A DRAFT disclaimer and a pointer to Step 5 round it out. This concise report is the summary shown at the end of Step 4 of the skill, found in the healthcare plugin of anthropics/healthcare.